**Three Claude Code variables that skip cloud authentication**

`CLAUDE_CODE_SKIP_ANTHROPIC_AWS_AUTH` skips client-side authentication for Claude Platform on AWS, for gateways that sign requests themselves. `CLAUDE_CODE_SKIP_ANTHROPIC_GOOGLE_CLOUD_AUTH` skips Google Cloud authentication for Claude Models on Google Cloud (Anthropic managed), for gateways that attach the credentials themselves. `CLAUDE_CODE_SKIP_BEDROCK_AUTH` skips AWS authentication for Amazon Bedrock, for example when you use an LLM gateway. Each of these Claude Code environment variables is tied to one platform.